A sales dashboard reveals exact figures only when the pointer rests on a chart bar. The developer of a reporting agent needs it to hover without clicking, see the tooltip, and know where the pointer is.

Three member tools of Claude's computer use toolset, `computer_toolset_20260801`, cover this. `mouse_move` takes `coordinate: [x, y]` and moves the cursor without clicking, which is how a hover is done. `screenshot` takes an empty input, `{}`, and returns the full display as an image. `cursor_position` also takes `{}` and reports the cursor's current `[x, y]` as text:

```json
{
  "type": "tool_use",
  "id": "toolu_01Ekh3vqB6yTs2mNc4Rw8pLd",
  "name": "cursor_position",
  "toolset_name": "computer",
  "input": {}
}
```

The application runs the call and answers with a short text result in screenshot pixels, such as `X=512, Y=384`.